# Questions about in-app Entra ID sign-in for Claude Code

These answers apply to Claude Code in the terminal, managed from the Enterprise Admin Console, on an in-app Entra ID connection whose sign-in flow is `broker`. The broker is the operating system's Microsoft sign-in component, which Claude Desktop can use and terminal Claude Code can't. "The switch" means **Allow Claude Code to sign in with the browser instead of the Entra broker**.

**Whose credentials sign model requests if the switch stays off?**
The developer's own Azure credentials sign them, and Claude Code uses the organization's connection.

**What changes once the switch is on?**
From Claude Code 2.1.345, prompts are refused until the developer signs in with `/login`. The developer's own credentials don't sign model requests. A cloud credential set by a computer's managed settings is kept.

**Can a setting prevent the refresh token from being stored?**
No field on the **Connection** page does that for in-app Entra ID sign-in. Its scopes can't be edited and they contain `offline_access`, so the refresh token that Entra returns is stored by Claude Code.

**Does turning the switch off remove that token?**
It doesn't. The stored sign-in stays on the computer until the developer runs `claude auth logout`, and turning the switch off revokes nothing.

**How can an administrator make stored refresh tokens unusable?**
Revoke the developers' sessions in Microsoft Entra. Expect two side effects: the developers' other Microsoft sign-ins end, and Claude Desktop prompts them to sign in again.